**Letting Claude forward mail or send a draft from Outlook**

Forwarding a message or sending an existing draft through the Microsoft 365 connector in Claude for Government involves two permissions. Claude Desktop performs pre-send checks for those actions, and the checks rely on a permission that reads mail, which can be `Mail.Read`, `Mail.Read.Shared` or `Mail.ReadWrite`. The sending itself, done on the member's behalf, comes from `Mail.Send`. That same write permission is the one an administrator selects under **Access** on the Config page's **Microsoft 365** card when Claude should send new mail for members.